Partner-operated platforms set their own regional prices for Claude, so Amazon Bedrock and Claude Models on Google Cloud (Google managed) fall outside the 1.1x rule. Elsewhere, keeping inference in the US on Claude 4.6 and later models costs 1.1 times the standard rate. The first-party Claude API, Claude Platform on AWS and Claude Models on Google Cloud (Anthropic managed) charge it for `inference_geo: "us"`. Claude in Microsoft Foundry, where that parameter isn't applicable, charges the same multiplier for deployments hosted on Azure with the US Data Zone Standard deployment type.